A remote code execution vulnerability, exploitable through DNS rebinding, turned up in a new feature of an internal Anthropic tool. The feature depended on starting a local HTTP server intended to accept local connections. By Anthropic's account, this happened the week before its August 6, 2025 announcement, and the fix went in before the PR (pull request) was ever merged. The flaw was spotted by the security review GitHub action for Claude Code.